**All folders or only listed folders in Claude Desktop**

An organization that lets members open local folders in Claude Desktop picks between "Allow all folders" and "Allow only the folders on the list". The pick matters only while the parent setting, "Allow workspace folders", is on, because neither option has an effect when it is off. The Compliance API activity feed (`GET /v1/compliance/activities`) reports the list-only option as true and the all-folders option as false or null. Switches between them are logged under the update type `claude_desktop_workspace_folders_limited`, object `ClaudeDesktopWorkspaceFoldersLimited`.